A graduate student named Ife wants Claude to answer questions about her lab's equipment protocols. She has a laptop and a free weekend, and she wants to know the smallest set of parts that a first version needs.

Level 1 of Anthropic's Claude Cookbook guide on Retrieval Augmented Generation (RAG), dated July 2, 2024, is that starting point. RAG lets Claude draw on a knowledge base such as her protocols. The basic system in the guide has two retrieval ingredients: an in-memory vector database and embeddings from Voyage AI. The embeddings come from the Python library `voyageai`, while the `anthropic` library handles interaction with Claude:

```
%pip install anthropic
%pip install voyageai
```

Ife also needs an API key from Voyage AI and another from Anthropic. Summary indexing and re-ranking are later levels of the guide, so the basic version works without them.